# Questions and answers: failed plugin installs in Claude Code

**The `/plugin` menu closed and printed `Failed to install: <plugin> (<reason>)`. What happened?**

None of the plugins you selected in the menu installed, and Claude Code summarized the failures as it closed. The summary can also read `Couldn't install: <plugin> (<reason>)`. In both wordings, fix whatever the parenthesized reason names.

**Why does the reason look incomplete?**

Some reasons appear with only their first line, git's output from a failed clone among them. You can tell a reason was shortened because the summary finishes with `Installing a plugin from its details (Enter) in /plugin shows its full error.`

**Where is the complete error?**

Open `/plugin`, go to the **Discover** tab, select the plugin and press **Enter** to install it from its details. Should that install fail, the details view shows the whole error.

**What does `Could not move the new copy of this plugin version into <path>` refer to?**

During an install, Claude Code downloads fresh plugin files and moves them into that version's folder in the plugin cache. This message says the move didn't complete, most often because another program was using the folder at the time. The file-system code, for example `ENOTEMPTY`, is shown in parentheses.

**How do I get past the move error?**

Close any other Claude Code sessions, editors and terminals using the plugin's folder under `~/.claude/plugins/cache`, and run the install again.

**The message mentions the cache folder's permissions. Is the fix different?**

Yes. Restore your write permission on the folder the message names, free disk space, and then repeat the install.